Asked by a colleague how many processes the Claude workers should be allowed to spawn, Hannah was about to guess a round number. She manages runners for a Claude Code self-hosted environment, which runs cloud sessions on her company's infrastructure and is in public beta on Team and Enterprise plans.

The number can be calculated. She measures how many processes and threads one session needs, multiplies by the number of sessions that share the limit, and leaves headroom above the result.

Say one session peaks at 300 processes and threads, and four sessions share the limit. The total need is 1,200. A limit of 2,400 leaves room for builds that need twice as much. The margin matters because at the limit the kernel refuses new processes and threads, and commands, builds and tests in any of the sharing sessions can fail.